Suppose a Slack channel has a Claude Tag bundle with a credential for a service, and its workspace has another bundle whose credential covers the same request. Claude uses the channel's credential. The overlap arises because a channel inherits bundles from its workspace and from the **Slack** page, which covers every connected workspace and channel. These levels are called scopes, and Claude Tag resolves competing credentials by taking the one from the narrowest scope.